**Which credential a cURL call to Claude carries**

Who is making the call determines the credential for a cURL request to the Claude Messages API. An automated workload, a CI job for instance, presents a Workload Identity Federation token. A Developer API key, if you have one, can stand in for a token. A person signed in through the `ant` CLI reuses that sign-in's access token, substituting the output of `ant auth print-credentials --access-token` into the header:

```bash
-H "content-type: application/json" \
-H "Authorization: Bearer $(ant auth print-credentials --access-token)" \
-H "anthropic-version: 2026-10-21"
```